The founder of a two-person startup has a Vaadin 25 application that works correctly but looks plain, since nobody has changed the default styling. She has no design brief, and the best she can say is that it should look better before a customer demo. The Vaadin Skills plugin for Claude includes `vaadin-frontend-design` for this kind of request. The skill guides the agent in creating visually distinctive, polished Vaadin 25 interfaces that go beyond default theme styling. Its description says it should be used when a user asks something like "make it look good", so her loosely worded wish is one that the skill is meant to handle. She adds Vaadin Skills from the Claude marketplace and can phrase the request in those words.